`brand-mark-drawing-megascenes` is a component of the Logo Generator plugin in the Claude marketplace. Its description reads: "Use when the person wants a finished vector brand mark: create the finished file with MegaScenes and give them its file link." The instruction to Claude has two steps, which are making the finished file with MegaScenes and then passing the file link to the person.